**Direct registration: when a self-hosted runner needs it**

Direct registration with Anthropic, which skips the self-hosted Agent Proxy for a Claude Code runner's registration, is meant only for cases that need it, such as these:

* You strip the `Authorization` header.
* The runner itself can't reach the proxy, or only a wrapper script trusts the proxy's certificate authorities (CAs).
* A wrapper script, lifecycle hook, or service verifies, decodes, or exchanges the session token, checks its format, or sends it to the Anthropic API directly.
* Sessions start a runner of their own.